**I was planning to have Claude split a big dataset job across several cores in the code execution sandbox. How many cores do I get, and how much memory?**

There is only one. The container behind Claude's code execution tool has 1 CPU, so there are no extra cores to spread the job across.

The other two resource limits are both 5 GiB: the container has 5 GiB of RAM and 5 GiB of workspace disk storage. Whatever Claude loads into memory must fit within the RAM limit, and the files in the workspace, including inputs, intermediate files and outputs, must fit within the disk limit. For a dataset near those sizes, ask Claude to process it in pieces.